"You review pull requests for correctness, security, and readability." A sentence like that is a system prompt, and it can sit as plain text in a file that also configures the Claude API agent. Settings such as `name`, `model`, and `skills` go above it as frontmatter. Saving the file under `agents/` is enough for its kind to be inferred from the path. The result is a Markdown agent file for `ant apply`, available in `ant` CLI 1.30.0 or later.

```markdown
---
name: Code reviewer
model: claude-opus-5-6
skills:
  - ../skills/pr-summary
---

You review pull requests for correctness, security, and readability.
```